**Decision guide: how people and triggers fit into a Claude Managed Agents run**

Agents on Claude Managed Agents (CMA) differ in what starts them and in where a person steps in. The example bank of the launch-your-agent skill, collected on 2026-06-14, describes official Anthropic examples for each case.

**Does an outside event start the work?** The sre_incident_responder cookbook is the match. A pager alert leads to an investigation and a pull request, and the agent pauses for human approval before merging. Along the way it demonstrates webhook event-triggered sessions, custom tools, human-in-the-loop gating and Skills, which suits on-call agents.

**Does the clock start it?** According to the bank, the Scheduled deployments docs page uses a weekly compliance scan as its running example, in the America/New_York time zone with this cron schedule:

```
0 20 * * 5
```

The launch post names two more intended uses, a nightly data sync and a daily digest.

**Is the approval step the part to learn?** CMA_gate_human_in_the_loop focuses on it. The tutorial handles expense approval through two custom tools, `decide()` and `escalate()`, and teaches the `requires_action` idle bounce.

**Does the work need steering over many turns?** CMA_orchestrate_issue_to_pr carries an issue through a fix, a pull request, CI, review and merge, including recovery when something goes wrong mid-chain.

**Will the agent need more material after it has started?** CMA_explore_unfamiliar_codebase teaches grounding in a codebase and uses `sessions.resources.add` to add resources to a running session.